**A service our agents call from their sandboxes listens on an unusual port instead of 443. How do I get that traffic through on self-hosted Claude Managed Agents?**

Put the port in the allowlist entry. The setting is `egress.allowed_hostnames` (environment variable `CMA_EGRESS__ALLOWED_HOSTNAMES`), and it lists the exact public hostnames that sandboxes can reach through the egress gateway. It has no default.

An entry like `api.example.com:8443` opens port 8443 on that host and no other port. The bare form, `api.example.com`, opens port 443 for `https` URLs and port 80 for `http` URLs, so it won't cover 8443.

Set the list only together with `egress.gateway_enabled: true`. If the gateway isn't enabled, the server doesn't start with this setting present.